On Monday morning a museum's digital collections specialist discovers that the agent cataloguing new photographs is paused. She needs to know whether a colleague paused it or whether a run failed.

The Anthropic Terraform provider exposes this through `paused_reason`, a read-only attribute of the `anthropic_beta_deployment` resource. A deployment is a configured instance of an agent, bound to what it needs to run autonomously. Its `paused_reason` has two read-only nested attributes, `error` and `manual`. The `error` branch contains a further attribute, also named `error`, so the full path is `paused_reason.error.error`, and that attribute holds the failed run's error.

She looks at `paused_reason` first to see which of the two applies, then, for a failure, at `paused_reason.error.error`. All of these are read-only, so none of them goes into her configuration as a setting.